Two symptoms in a `/claude-api build-eval` report for a Claude-powered app point to two different missing files in a variant directory. A variant with no data at all lacks the file carrying each case's scores, performance metrics and tags, which is `results.jsonl`. Having no click-through from a case to its conversation, and so no way to audit what the app did, means the transcript `traces/<id>_rep<k>.json` is absent.